Reports V2 (CX Analytics) and Reports (Legacy Reports) are two reporting tags of the Zoom Contact Center API, as listed in the endpoint inventory of the partner-built Zoom plugin for Claude. A tag is a named group of endpoint operations. The inventory file, `contact-center.md`, counts 11 operations under Reports V2 (CX Analytics) and 7 operations under Reports (Legacy Reports).